`parse()` and `stream()` in the Claude Python SDK still accept a Pydantic model through the deprecated structured outputs parameter `output_format`. When migrating to Claude Opus 5.6, such calls need no edit and no beta header, because the SDK transmits the model as `output_config`. A schema dictionary is treated differently: in v1.0 and later, the SDK raises a `TypeError`.

```python
from pydantic import BaseModel

class City(BaseModel):
    name: str

client.messages.parse(
    model="claude-opus-5-6",
    max_tokens=1024,
    output_format=City,
    messages=[{"role": "user", "content": "Which city is the capital of France?"}],
)
```